**What's the rule for which thinking blocks show up in `input_tokens`?**

*I keep hearing both "thinking counts" and "thinking gets dropped." Which is it?*

Both statements can be true, depending on where the block sits and which model you count against. In Claude token counting (`messages/count_tokens`), there are three cases:

- Thinking in the current assistant turn counts toward input tokens.
- Thinking blocks from previous assistant turns count on models that keep all prior turns.
- Thinking blocks from previous assistant turns do not count on models that keep only the last turn, because the API strips them.

So only the older blocks vary by model. To get a figure that matches your setup, pass the conversation with its thinking blocks and set `model` to the one you plan to use.